Claude Managed Agents is Anthropic's managed agent infrastructure, which lets code run agent sessions in managed cloud sandboxes. It is available through four routes: the first-party Claude API, Amazon Bedrock, Claude Platform on AWS, and Claude Models on Google Cloud (Anthropic managed). In the Claude API, the Agents, Sessions, and Environments APIs used for it are in beta.